**"Update the changelog and open a PR" needs two pieces of config**

That instruction to a Claude Managed Agents agent contains two different abilities. Changing the changelog takes access to the repo's files, which a `github_repository` mount supplies. Opening the pull request takes something that the mount lacks, because the mount covers only the filesystem. The missing ability comes from an MCP server, the way an agent connects to a third-party service. Add the GitHub MCP server to the agent so that it can call `create_pull_request`.